**Porting a meeting-notes bot. It sends recordings as `input_audio` parts, and sometimes a PDF agenda as a `file` part. Will Claude just skip those through the OpenAI SDK?**

They won't be skipped; the whole request fails. Anthropic's OpenAI SDK compatibility layer supports neither audio inputs nor file inputs, and a request containing an `input_audio` or a `file` content part comes back with a 400 error. This differs from most other unsupported fields, which the layer ignores silently.

Strip both kinds of content part from any messages you send through the layer. For the agendas, PDF processing is part of the native Claude API's full feature set, so that piece of the bot belongs on the native API.